Case ids for a warehouse shift-scheduling assistant were imported from a spreadsheet, and one of them reads `../../notes`. The developer's page script joins each id into a file path to link its trace, so that row points somewhere outside the run.

Under the Claude API eval and hillclimb workflow, a path taken from the data, such as an id or a `ref`, is itself data on any custom page built beyond `report.html`. The script reads, inlines or links it only if it is a regular file that resolves inside the flow directory, the folder holding the run's files. For an inputs review page, the boundary is the directory that the inputs came from. Symlinks, `..`, absolute paths and URLs are all rejected. The `../../notes` row therefore gets no link, and the same check runs before any file's contents are read or inlined.